**I always leave proxy buffering on. Any reason to change that for Managed Agents uploads?**

*Fifteen years of ops habit here. I'm fronting a self-hosted Claude Managed Agents server, and people will upload images and documents for agents to read.*

Make an exception for this endpoint. Those uploads go through the Files API, a preview feature on self-hosted servers, as `POST /v1/files` requests, and buffering should be turned off on any proxy that passes them along to the server. If the traffic crosses more than one proxy, check each of them. The setting belongs to a group of four that let large, slow uploads through. The other three are a 500 MB body allowance, a 50-minute request allowance, and an idle timeout longer than 10 minutes.